An `is_error` tool result reports a failure back to Claude, and it must answer a specific `tool_use_id`. That rules it out for one case in the Claude TypeScript SDK's streaming beta tool runner: tool-input JSON that cannot be parsed at all. The `tool_use` block never completed, so no `tool_use_id` exists to reply to. The turn has to be re-issued with a new runner.

```typescript
runner = client.beta.messages.toolRunner({ ...runner.params });
```